**How much, how long, and for what purpose**

A developer adopting a Claude API feature that stores data may have three questions. How much is kept? No more than the feature technically needs to work. How long? Until it is purged on the shortest practical time to live (TTL), with the duration stated on the feature's own page where a specific TTL applies. That page also says what is held. Can it train models? Not unless the customer gives express permission. These answers are Anthropic's commitments for retained data.